# Decision guide: which side handles each tool in Claude Managed Agents?

Moving from the Claude Agent SDK to Claude Managed Agents (beta, `managed-agents-2026-04-01`) involves sorting an agent's capabilities by kind, because each kind has its own destination.

**Does the agent use the SDK's built-in tools?** Put `{"type": "agent_toolset_20260401"}` in the agent's tools. The tool set is the same, but execution leaves your process and filesystem for the session sandbox, where it works against `/workspace`.

**Is the capability a function you wrote?** Declare it as `{"type": "custom", ...}` on the agent. The function keeps running in your process, and no automatic dispatch occurs as it did in the SDK. Your client reads `agent.custom_tool_use`, executes the function and replies with `user.custom_tool_result`.

**Does it come from an MCP server?** The SDK's `mcp_servers` option (TypeScript: `mcpServers`) covered configuration and authentication together. Managed Agents divides the job: the agent carries the server declarations, and a vault on the session supplies the credentials.

**Should a call wait for approval?** In the SDK, `permission_mode` and `can_use_tool` (TypeScript: `permissionMode`, `canUseTool`) governed this. The replacement is `permission_policy`, set per tool, which Java and PHP call `permissionPolicy` and C# and Go call `PermissionPolicy`. It takes one of three values:

- `always_allow`
- `always_ask`, the choice for reviewing every built-in tool call
- `auto`, which has the server evaluate each call, so one judged safe runs without reaching your client

When a call pauses for your approval, your client responds with a `user.tool_confirmation` event.